**Q: I'm writing a little status indicator as a Claude Code mod. How do I find out whether the session is working, waiting or doing nothing?**

Claude Code 2.1.333 (November 30, 2026) added a `session.state` event for mods, with three states: busy, waiting and idle. Hook that event to hear about the session's state. When you want to read the value directly, call `$.session.info()`, which gained a `state` field in the same release.

Be aware that existing hooks on `*` and `session.*` started hearing `session.state` too. A wildcard hook written before 2.1.333 receives this event without any change to its code, so check that it copes with an event name it did not receive before.